A developer making a trip-planning service has one assistant doing everything: flights, hotels, local events and a final sanity check. He has started sketching home-made glue code to hand pieces of the job to helper assistants and wonders where such an arrangement belongs on Claude Platform. In Claude Managed Agents, it is configured on the agent object, the persisted and versioned configuration created at `/v1/agents`. The field is `multiagent`, an optional object that covers three things: subagents, dynamic workflows and the advisor. Like the other agent fields, `multiagent` is top-level, sitting beside `name` and `model` without a wrapper. Because it is part of the stored agent, his delegation setup is saved with the configuration that sessions reference by ID. A single assistant working alone omits the field.